`America/New_York`, set as the `timezone` of a Claude Managed Agents (beta) scheduled deployment, ties its cron schedule to New York's local clock. A scheduled deployment starts agent sessions on that schedule, and the field accepts any IANA identifier, such as `"America/Los_Angeles"`. Matching is literal against the wall clock, so `"0 20 * * *"` fires at 8:00 PM local time under EST and under EDT alike. Two exceptions fall on daylight saving change days: a local time that is skipped at spring-forward, such as 2 AM, is not triggered, and a local time that repeats at fall-back fires twice.